**Loading your own copy of an organization-required Claude Code plugin**

Suppose your organization requires a plugin in Claude Code, and you have your own copy of it that you load with `--plugin-dir`. Claude Code ignores your copy in favor of the organization's. Giving your copy a different `name` field in its manifest lets it load too. The message that signals this situation is `--plugin-dir copy of "<name>" ignored: your organization requires its own copy`.